Latency, cost and depth of thinking are tied to a single setting on Claude Fable 5.2. A team that uses `claude-fable-5-2` for multistep deep research and also for producing finished spreadsheets has two workloads, and each should get its own choice of level. The setting in question is the effort parameter, which defaults to `high` for this model on the Claude API.